`toolChoice` in Java and PHP, `ToolChoice` in C# and Go, and `tool_choice` elsewhere all name the same Claude API setting. Changing its value invalidates the messages prompt cache, the last level of the `tools` → `system` → `messages` hierarchy. On models with preserved thinking, the change leaves thinking blocks valid even though the cache is affected. If the setting has to vary in the middle of a conversation, consider placing `cache_control` breakpoints before the point where it varies.